**Q: I passed just the agent ID string when creating a Claude Managed Agents deployment. How can I tell which version it actually runs?**

Read `agent` in the response. The deployment object returned by the beta `POST /v1/deployments` endpoint reports `agent` as a reference object that has been resolved to a concrete version, with the fields `type: "agent"`, `id` and a numeric `version`. A bare ID string in the request pins the latest version, and the response shows which number that was:

```json
"agent": {"type": "agent", "id": "YOUR_AGENT_ID", "version": 3},
"archived_at": null
```

The `archived_at` field shown next to it describes the deployment itself. It is null while the deployment is not archived, and otherwise holds the date-time when it was archived.